OpenTelemetry tracing on Claude Platform is available on every Claude model. OpenTelemetry (OTel) is a vendor-neutral standard that most observability platforms support, and both the Claude API and the Anthropic SDK can use it to record requests as traces. The feature is stable, and no model is excluded from it. Coverage varies along a different line: the platform that serves the requests determines whether tracing is listed for the Messages API alone or for Managed Agents as well.